The destination check in the launch-review skill, part of the product-legal plugin in Anthropic's claude-for-legal repository, looks at where output is going before it is produced. The skill holds that public channels, company-wide lists, counterparties or opposing counsel, vendors, and clients (for work product) waive privilege protection. If a destination the user named looks outside the privilege circle, Claude is told to flag it and offer a privileged version for legal only, a sanitized version for the broader channel, or both. It must not silently apply a privileged header and then help paste the text where that header won't protect it.